**Before, during and after the archive step**

Claude Platform refuses `DELETE /v1/user_profiles/{id}` with a `400` while the user profile (an end customer's `uprof_` record) is attached to a workspace that hasn't been archived. Archiving is irreversible, which splits the work into three phases. The workspace steps use the Admin API and need admin access, although a workspace can also be archived in the Claude Console.

**Before: find and empty.** List the workspaces, read every page of results, and collect those whose `user_profile_id` equals the profile's ID. On Claude Platform on AWS, repeat the listing for each AWS account and region in use. This is the last chance to handle each workspace's data. Take out whatever is still needed, and delete whatever has to be erased. Files and message batch results aren't deleted by archiving, and once the workspace is archived they can be neither downloaded nor deleted.

**During: archive every match.** Each archived workspace stops accepting requests, and its files and batch results go out of reach. One missed workspace keeps the delete blocked, since all workspaces with the profile attached must be archived.

**After: delete and expect a leftover reference.** Send the delete through a workspace that is still unarchived. Should a `400` come back anyway, do what its message says, which may be to wait a stated time and retry. When the delete has completed, the archived workspaces go on showing the deleted ID in `user_profile_id`. There is no way to clear that value, and its presence doesn't mean that the delete failed.